# MCP Apps: Servers That Also Serve an Interface

Anthropic's GitHub repository anthropics/claude-plugins-official contains a plugin called `mcp-server-dev`, and one of its skills, `build-mcp-app` (version 0.1.0), guides the construction of an "MCP app." The skill applies when someone wants a tool to show a form, picker, dashboard or confirmation dialog inline in the conversation. It is meant to follow the plugin's `build-mcp-server` skill once that skill has settled the deployment model, or to be used directly when the developer already knows that UI widgets are wanted.

The skill defines an MCP app as a standard MCP server that also serves UI resources, meaning interactive components rendered inside the chat surface. According to the skill, one build runs in Claude, in ChatGPT and in any other host that implements the apps surface. The interface layer is additive: tools, resources and the wire protocol remain what they are in a plain MCP server.

That additive design shows in how a widget is attached. A widget-enabled tool is registered twice over. The tool itself points to its interface through `_meta.ui.resourceUri`, and its handler returns plain text or JSON, never the HTML. A second, separate registration creates the resource that serves the HTML. When Claude calls the tool, the host fetches that resource, renders it in an iframe, and passes the tool's return value into the iframe through the `ontoolresult` event.

The most common way to deploy this is the remote MCP app, a hosted streamable-HTTP server. Widget templates live on the server as resources, and tool results reference them. The host retrieves a template with `resources/read`, displays it in an iframe sandbox, and brokers the messages that pass between the widget and Claude.